Raising `max_concurrent_calls` lets the Claude Managed Agents SDK session tool runner (Python, TypeScript and Go) work on more than one custom tool call at once. Custom tools are those that your application executes, and the runner otherwise takes their calls one at a time. The setting is worth raising when the session uses async tools or subagents, provided your tools can overlap with one another.